A confidence interval accompanies the headline score in the summary line that a Claude app's eval runner prints, and it lets the reader separate signal from noise. The summary is the last of the runner's tasks. Before printing it, the runner loads the inputs, runs the app against each one, grades every output and writes the per-case results to disk.